**Other tasks remain readable in a HIPAA-ready organization by default**

In a HIPAA-ready organization on the Enterprise Admin Console, Claude Desktop on third-party (3P) begins with the search of other sessions stopped, but Claude keeps two abilities. It lists and reads the user's other tasks from a task, and it opens artifacts of other sessions from a chat. Ending those requires an administrator to put both `mcp__session_info__list_sessions` and `mcp__session_info__read_transcript` in `disabledBuiltinTools`. The partial block comes from the off-by-default state of **Search and reference chats**, a toggle that starts on in all other organizations.